**Change ticket template: end EFS, keep the profile, no ZDR**

*Use when:* your platform on Claude Platform is ending Enterprise Frontier Safeguards (EFS) for one customer, their user profile stays, and you won't serve them with zero data retention (ZDR). A customer who will be served with ZDR keeps the eligibility mark and needs only Task 1, with their requests sent through the workspace for ZDR traffic unless the rules for stopping ZDR apply.

**Task 1: Move the traffic off EFS**
- Start by checking how to serve customers without EFS. Leaving EFS doesn't guarantee acceptance, because the workspace without EFS can refuse this customer's requests too once their approval ends.
- If the customer holds their own bucket, record that you asked them first.
- Route requests through the workspace without EFS, still sending the user profile ID.

**Task 2: Remove the eligibility mark** (blocked by Task 1)
- Method A: in the Claude Console, open the user profile and turn off **EFS eligible**.
- Method B: use the API. The instructions for removing the mark are written for ZDR, and the EFS request is identical.

**Task 3: Confirm the status** (blocked by Task 2)
- Retrieve the user profile and read `programs.efs`, which C# and Go spell `Programs.Efs`.
- Expected result, usually within seconds: `null`. Python and Rust show `None`, Ruby shows `nil`, and Java shows `Optional.empty()`.
- Time mark removed: ______ Time field cleared: ______

**Escalation:** if the field is still populated 10 minutes on, some features might remain in effect, so contact your Anthropic account team. Note on the ticket whether Anthropic also approved the customer's own application, since that approval can keep the field populated.